**Pagespool for SiteOne Crawler**

"Pagespool for SiteOne Crawler" is one of the components included in Website SEO Audit, a plugin by Pagespool in the Claude marketplace. The plugin's listing states that this component connects to api.pagespool.com. It appears under the heading "What's included", next to the plugin's other listed item, website-seo-audit.